Permissions in MCP authorization are designed to start small and grow. A baseline covers basic functionality, and additional scopes are requested step by step as they become necessary, using the step-up authorization flow. According to the 2026-07-28 Model Context Protocol specification for HTTP-based transports, the place where a server expresses that minimal baseline is the `scopes_supported` field of its Protected Resource Metadata document.